**Is the Inference hooks transcript a full copy of everything Claude was given?**

*I used to think it mirrored the whole model input.*

It is narrower than that. The transcript that Anthropic posts to a Claude Enterprise organization's AI security server is the conversation up to the current model call. It holds message text, tool calls and their results, text extracted from attachments, and prior turns.

Four things are never in it: system prompts, tool definitions, Claude's hidden reasoning, and raw file bytes. A policy that expects to read any of them from `messages` will find nothing. For file bytes, the only frame that can hold them is the file frame (`type` is `"file"`), which is sent in organizations that have **Check files** on.